An admin who needs an API key to invite members, change roles, or carry out other sensitive Admin API requests makes that possible in the Claude Console. Sensitive here means able to alter access, reduce protections, or move organization data. The admin opens the Security page (https://platform.claude.com/settings/security) and switches on the setting labeled **Allow API keys to perform sensitive actions**.